**When Claude's first answer about your code is unclear**

An initial response about code from a GitHub repository may need clarification. The suggested move is to ask a follow-up question. If you asked Claude to explain how request authentication works in the repository and one step remains unclear, ask about that step next. For people who add repository content to a Claude project (a workspace with background documents shared across chats) through the GitHub integration, this best practice is named "iterate and refine."